`CLAUDE_CODE_USE_BEDROCK` and `CLAUDE_CODE_USE_FOUNDRY` must be unset, if they are set, for Claude Code to use Claude Platform on AWS, because Amazon Bedrock and Microsoft Foundry take precedence in provider routing. Claude Platform on AWS is also opt-in: AWS credentials in the environment don't activate it. The provider is selected with `CLAUDE_CODE_USE_ANTHROPIC_AWS=1`.

```bash
unset CLAUDE_CODE_USE_BEDROCK
unset CLAUDE_CODE_USE_FOUNDRY
export CLAUDE_CODE_USE_ANTHROPIC_AWS=1
```